Script imports from a CDN do not work inside an MCP app widget, because the iframe that hosts the widget has a CSP (Content Security Policy) that blocks them. A widget's client library therefore has to travel inside the HTML itself. For this reason, all templates in the widget-templates reference of the `mcp-server-dev` plugin's `build-mcp-app` skill embed the `@modelcontextprotocol/ext-apps` package's `App` class inline at build time.